**Q: What can I set on `anthropic_beta_bedrock_memory_stores`? Full list, please.**

That data source, which lists memory stores in the Anthropic Terraform provider (public beta), takes six arguments, and none of them is required:

- `betas` (List of String) holds extra values for the `anthropic-beta` header.
- `created_at_gte` (String) keeps stores created at or after a time.
- `created_at_lte` (String) keeps stores created at or before a time.
- `created_by_me` (Boolean) keeps only stores that the caller created when it is true.
- `include_archived` (Boolean) adds archived stores to the results.
- `max_items` (Number) caps how many items are fetched.

Both Boolean arguments default to false. The results come back in the read-only `items` attribute.